Dana leads support for a logistics dashboard and is stuck between two urgency levels. A customer's feature is broken, and she can't yet tell whether a workaround exists or how many users are affected.

The `/ticket-triage` skill in Anthropic's customer-support plugin ranks tickets from P1 (Critical) to P4 (Low), and each level carries an SLA expectation, meaning a response-time commitment. P2 (High) calls for a response within 4 hours, while P3 (Medium) allows 1 business day. When priority is in doubt, the skill says to err on the side of higher. Its reason is that "it's easier to de-escalate than to recover from a missed SLA".

Dana marks the ticket P2. If a workaround turns up and only a small team is affected, she can lower it to P3. The advice applies when there is real doubt about the priority.